**Where in hosted Claude Managed Agents do I switch model calls over to our cloud provider? I can't find the option.**

You won't find it there, because the choice of inference provider exists only in self-hosted Claude Managed Agents. A server that you run can send model calls to the Claude API, to a cloud provider, or to your own model gateway.

The choice affects other features. Web tools and fast mode depend on your inference provider, and a `url` source in a user message loads only when the server calls the Claude API with no model gateway. To request access to self-hosted Claude Managed Agents, contact your Anthropic account team.